A retail buyer uploads a sales dashboard with floating callout notes, drawn arrows and clickable filter panels, and asks for one new column. Losing any of those would make the dashboard harder for the team to use.

Anthropic's xlsx skill, in the anthropics/skills repository, warns that saving an uploaded workbook with the Python package openpyxl drops its text boxes, shapes and slicers. It tells Claude to check before saving. First, search the workbook's `xl/drawings/` folder for this string, including the trailing space:

```
<xdr:sp 
```

Then look for an `xl/slicers/` part. If either is found, the skill gives Claude two options: tell the user, or edit the sheet XML directly. For the buyer's dashboard, that check comes before any save through openpyxl.